**Thinking blocks and the `thread` field with async tools**

Thinking blocks in earlier responses are supported when a Claude Messages API conversation uses async tools, which answer slow calls with `status: "running"` and send the outcome later. Check the applicable rules first if you plan to add or edit the wait tool entry in a conversation already under way, or to edit or drop an earlier call or result. The `thread` request field is supported with limits, so review how async tools behave on a thread before sending it.